**Q: I know the labels shown in the app, like "Inference provider", but my MDM profile needs the real key names. What are the basic connection keys for Claude Desktop on 3P?**

Five general keys in the Connection category of Claude Desktop on 3P (third-party) map to app names as follows:

- `inferenceProvider` appears as Inference provider.
- `inferenceCredentialKind` appears as Credential kind.
- `inferenceSessionLifetimeSec` appears as Sign-in session lifetime.
- `inferenceCustomHeaders` appears as Custom inference headers.
- `userContentRendererUrl` appears as Artifact preview iframe origin.

Watch the last one: it doesn't start with `inference`, so a search on that prefix will miss it. All five carry the Admin Console badge, which means that they also work with an Admin Console deployment.